The Zapier connector for Claude includes a "Files and tasks" category that covers Google Sheets, Airtable, Notion, Google Drive, OneDrive, Dropbox, Asana, Trello, ClickUp, and monday.com. A separate "Webhooks" category lets Claude make GET or POST requests using Webhooks by Zapier. The marketplace listing places both among the one-off actions available from chat.